**Q: Why does the employment-legal plugin bother with state-by-state add-ons? One company-wide policy seems simpler.**

The `policy-drafting` skill in Anthropic's employment-legal plugin (part of the anthropics/claude-for-legal repository) gives its reason in one sentence: "A policy that's right for California may be wrong (or unnecessary) in Texas."

It still keeps the simplicity of a single document. The skill drafts one core policy for everyone, then generates state supplements where the jurisdictional footprint, the set of states and countries where the company has employees, requires different rules. It also flags places where the law is currently shifting, so the reviewer can see which parts of the draft rest on rules in flux.